**Q: If I run `claude-science uninstall --purge` on Windows and regret it, can I restore everything from the Recycle Bin?**

No. With the `--purge` flag, the uninstall command of the Claude Science desktop app removes the app and permanently deletes your projects, artifacts, and conversation history. It also deletes everything else in the same folder, including files you put there yourself, and none of it goes to the Recycle Bin.

To remove the app while keeping your work, leave the flag out and run `claude-science uninstall`. The desktop app has closed and Claude Science is now in Claude, so add your work at claude.ai/move-claude-science before you delete any data.